A research interview that Anthropic conducts with someone on the Claude Free, Pro or Max plan runs through a survey tool named Anthropic Interviewer. People who use Claude only through a commercial offering do not get this tool there at present, because products like the Anthropic API and Claude for Work do not currently include it. Its place is on the Free, Pro and Max plans.